Forty car dealerships run a white-label chat widget from one vendor, and every conversation reaches the Claude API under the vendor's organization. The vendor logs dealer names in its own database, but worries that one dealership misusing the widget could bring consequences for the other thirty-nine.

User profiles, at `/v1/user_profiles`, address this. They are meant for code that serves end customers: a platform, a gateway or resold API access. The vendor registers each dealership once with `POST /v1/user_profiles`, stores the returned `uprof_` ID, and sends it as the `anthropic-user-profile-id` header on every request for that dealership. A safety enforcement action can then apply to that one customer instead of the whole organization.

The vendor's private log doesn't achieve this, because a request sent with no profile isn't attributed to any customer. Background jobs run for a dealership need the header too.